Reconstructing what a multi-agent system did is easier when a lead agent, or orchestrator, made its decisions in sequence. It gets harder when a single alert sets off a chain of events through five agents, since the history has to be pieced together from careful logs and correlation. Anthropic's April 10, 2026 post on coordination patterns lists this tracing and debugging difficulty as a weakness of the event-driven, publish/subscribe design named the message bus.